**Anatomy of a user-defined tool in the Claude API**

A user-defined tool is a capability that a developer describes to Claude in an API request so that Claude can call it. Every definition needs three fields: a `name`, a `description`, and an `input_schema`, which holds a JSON Schema for the tool's inputs.

```json
{
  "name": "get_weather",
  "description": "Get current weather for a location",
  "input_schema": {
    "type": "object",
    "properties": {
      "location": {
        "type": "string",
        "description": "City and state, e.g., San Francisco, CA"
      },
      "unit": {
        "type": "string",
        "enum": ["celsius", "fahrenheit"],
        "description": "Temperature unit"
      }
    },
    "required": ["location"]
  }
}
```

The name should be clear and descriptive. `get_weather`, `search_database` and `send_email` each say what the tool does.

The tool-level `description` is what Claude uses to decide when to use the tool. A good one is detailed, and it is prescriptive about when to call the tool as well as what the tool does. "Call this when the user asks about current prices or recent events" is an example of such a sentence. The short description above states only the tool's function, so a sentence about when to call it would improve it.

Inside `input_schema`, each property gets a description of its own. Here `location` is explained with a sample value, and `unit` is labeled as a temperature unit.

Two schema keywords shape the inputs further. A parameter with a fixed set of values uses `enum`, as `unit` does with `celsius` and `fahrenheit`. The `required` array lists only the parameters that are truly required. In this tool that is `location` alone, and other parameters are left optional with defaults.